# Comparing Three Views of Media State in a Zoom Video SDK Unity App

The Video SDK Unity preflight runbook, in the partner-built Zoom plugin of Anthropic's knowledge-work-plugins repository, addresses media state in three places. One says how to handle it, one says how to test it, and one says what to suspect when it goes wrong.

**Handling: the event and state check.** This part describes what the app should do. Participant state is to be keyed by user/session IDs. Video, audio and share streams go through subscribe and unsubscribe transitions, and the app should reconcile them. Reconnects and device changes count as first-class state transitions.

**Testing: the quick probes.** Here the runbook lists outcomes to confirm. Audio/video publish-subscribe operations should finish with the callbacks that are expected. A leave followed by a rejoin should work with no leaked listener or stream state. The remaining probe, listed first of the three, is that token issuance and the join flow succeed once from end to end.

**Diagnosing: the fast decision tree.** This part starts from a symptom. When media state is stuck, the runbook attributes it either to a listener binding or order issue, or to a permission or device problem.

**Where the views differ and overlap.** The handling check names three stream types, including share, whereas the publish-subscribe probe names audio and video. Devices appear in both the handling check, as device-change events, and the diagnosis, as a possible cause. Listeners appear in both the rejoin probe and the diagnosis.